**Q: I'm a scientist at a biotech company, not an academic. Is Claude's bioRxiv connector really meant for professors only?**

No, pharmaceutical and biotech scientists are among its intended users. They can monitor early-stage research relevant to drug targets, identify emerging therapeutic modalities and discover potential academic collaboration partners. The connector, which gives Claude access to bioRxiv and medRxiv preprints, is also intended for academic researchers, grant reviewers and funding officers, journal editors and publishers, science journalists, meta-researchers and bibliometricians, and PhD students and postdocs. Speed is a large part of the appeal: in fast-moving areas, preprints give researchers a 3-12 month lead time over formal publication. Those early manuscripts are not peer-reviewed.